**Four misconceptions about availability on Claude Platform, late May 2026**

Features released on the same day did not always reach the same platforms or models. These mistaken beliefs come from assuming they did.

**"Fast mode for Claude Opus 4.8 ran wherever the model ran."**
It did not. Fast mode, which speeds up output token generation at premium pricing, came to Claude Opus 4.8 on May 28, 2026 as a research preview on the Claude API only. In Claude Code, Max plan users began defaulting to it on that model the same day.

**"The 1M token context window was just as narrow."**
Its reach was wider. Claude Opus 4.8 (`claude-opus-4-8`) had the 1M token window by default on Amazon Bedrock, Google Cloud and Microsoft Foundry as well as the Claude API. Its output limit was 128k tokens.

**"Leaving Claude Opus 4.6 fast mode meant adopting Claude Opus 4.8."**
That was one of two routes. The deprecation announced on May 28, 2026 named fast mode for Claude Opus 4.7 as a migration target too. Staying put was not a lasting choice, since removal of Claude Opus 4.6 fast mode was set for approximately 30 days after launch.

**"Self-hosted sandboxes were on Claude Platform on AWS from their first day."**
There was a gap. A self-hosted sandbox lets Claude Managed Agents run tool execution somewhere other than Anthropic's infrastructure. The option became available on May 19, 2026, and its release on Claude Platform on AWS followed on May 29, 2026.